**Plan mode and mid-session switches to Manual mode**

**Plan** mode doesn't stop the failures that Claude Desktop on third-party (3P) hits when an LLM gateway or its provider rejects requests for the provider's Auto mode review. While Auto mode is available, Code sessions in **Plan** mode ask for the review too, and Claude can enter **Plan** mode on its own. Switching to **Manual** mode in a Code session where turns already failed may not stop them either, because that session keeps sending the review's `anthropic-beta` value.